**`anthropic-beta: ce-plugins-2026-09-01` on Validate Plugin Marketplace Repository**

The header `anthropic-beta: ce-plugins-2026-09-01` is accepted by Validate Plugin Marketplace Repository, the Plugins API endpoint that lets Claude Enterprise organizations check whether a marketplace on GitHub would synchronize into claude.ai. The header is not required. Leaving it out comes with one condition: the request must then send the `anthropic-version` header, for example `anthropic-version: 2026-10-21`.